**Q: First time using Anthropic's sandbox tool. How do I actually run something inside it from the terminal?**

Put `srt` in front of the command. `srt` is the command-line tool of the Anthropic Sandbox Runtime, which enforces filesystem and network restrictions at the OS level, and it wraps any command with security boundaries. Add `--debug` when you want debug logging, and use `--settings` followed by a path when you want a custom settings file instead of the usual one at `~/.srt-settings.json`.

```bash
# Run a command in the sandbox
srt echo "hello world"

# With debug logging
srt --debug curl https://example.com

# Specify custom settings file
srt --settings /path/to/srt-settings.json npm install
```

In each case the options for `srt` come first and the command being sandboxed follows them.